The Early Reachability Audit in the Claude Security plugin labels a protocol's required message ordering by where it came from. Spec-verified means it was checked against a copy of the written definition inside the target; no documentation is fetched and nothing outside the target is read. Spec-recalled means it was quoted from knowledge without such a copy. Code-reconstructed means it was taken from the code's declared intent: state enums, assertions, comments and handling of the symmetric peer. With neither a written definition nor declared intent, the message type is unconstrained. Recalled and reconstructed requirements are marked as weaker evidence.